**Putting the sandboxes' gateway settings into effect**

Editing `cma-values.yaml` so that `egress.mode` is `gateway` is followed by an upgrade in a self-hosted Claude Managed Agents cluster on Kubernetes. The command is `helm upgrade cma kubernetes/chart --namespace cma -f cma-values.yaml --wait`. It can halt with a conflict over `.spec.replicas`, and the recovery takes two moves in order. First run `kubectl -n cma scale deployment cma-dispatcher --replicas=1`, which sets the `cma-dispatcher` deployment to one replica. Then issue the same `helm upgrade` a second time.